**Certificates list: the check that follows each setup token**

**Certificates**, on the page of a Claude Enterprise MCP tunnel in claude.ai, is what an Owner compares with the certificate authority (CA) fingerprints printed from the tunnel's installs. The comparison is needed because revoking a setup token doesn't remove a CA that the token added. It is done once for each setup token and covers every install, including stopped ones and any that share a cluster or host. A tunnel that never had a setup token skips these steps.